"Transformation" cannot be measured, but "hours saved per week" can. That contrast shows the kind of success criterion a team should settle on for a Claude Cowork pilot. The timing matters too: the definition should be agreed with relevant stakeholders ahead of the launch. Anthropic makes this recommendation in its guide "Deploying Claude across your organization."